**Q: We shipped a bad version of a plugin to our Claude Enterprise members. Must I delete the plugin and upload it again, or can the Plugins API roll back?**

You can roll back without deleting. Send `POST /v1/organizations/plugins/{plugin_id}`, which chooses the version members are served. The same endpoint promotes a version. It is one of five endpoints on the plugins resource:

| Request | Effect |
| --- | --- |
| `GET /v1/organizations/plugins` | Lists the organization's plugins |
| `POST /v1/organizations/plugins` | Uploads a new plugin |
| `GET /v1/organizations/plugins/{plugin_id}` | Looks up one plugin |
| `POST /v1/organizations/plugins/{plugin_id}` | Selects the served version |
| `DELETE /v1/organizations/plugins/{plugin_id}` | Deletes the plugin |

The `POST` and `DELETE` calls accept an Enterprise Admin API key with the `write:plugins` scope.